**Doesn't the `auto` permission policy mean tools never wait for me?**

I set `PermissionPolicy = new BetaManagedAgentsAutoPolicy()` on my Claude Managed Agents toolset in C#, and I read "auto" as "approve everything". Can I skip writing any approval handling?

**Answer:** No, that reading is mistaken. Under the `auto` permission policy in Managed Agents (beta), a tool call can still pause for your approval, and the loop that streams the session's events has to answer it. The reply is a tool confirmation event whose `Result` is `"allow"` or `"deny"`:

```csharp
await client.Beta.Sessions.Events.Send(session.ID, new()
{
    Events = [new BetaManagedAgentsUserToolConfirmationEventParams { ToolUseID = id, Result = "deny" }],
});
```

`id` identifies the paused call. Ask a person or apply your own rule to decide. When nobody is watching the run, deny, and never allow every paused call.